The legend of a hillclimb `report.html` is narrow, and text beyond its width ends in an ellipsis, so criterion labels should not exceed 14 characters. A criterion with no label of its own is displayed under its identifier, which means a long identifier can be cut off too. That identifier is also the key in `scores{}`. In the hillclimb/v2 `state.json` it is the required `id` of the `Metric` object, and `label` defaults to it.

```json
{ "id": "tone", "kind": "float" }
```

This metric appears in the legend as `tone`.